**First project with the Claude API in Python: how do I ask a follow-up question without managing history uploads?**

Use the message thread helper (beta; `anthropic` 2.2.0 or later), which lets the Messages API hold the conversation briefly:

```python
import anthropic

client = anthropic.Anthropic()
thread = client.beta.messages.thread(
    model="claude-opus-5-6",
    max_tokens=16000,
    cache_control={"type": "ephemeral"},
    system="You are a cooking assistant.",
    unsupported_request_behavior="continue_unthreaded",
)

thread.send({"role": "user", "content": "Suggest a soup."})
reply = thread.send({"role": "user", "content": "What bread goes with it?"})

for block in reply.content:
    if block.type == "text":
        print(block.text)
```

Building the helper sends no request. The first `send` creates the thread and the second continues it. The answer's text is in the `content` blocks whose type is `"text"`. `cache_control` is optional and caches each turn, while `"continue_unthreaded"` makes the helper send without `thread` if the API refuses threads.